A solar installer's agent fills in city permit portals by looking at the screen, clicking, and typing. It runs on Microsoft Foundry, and after the model changed from Claude Fable 5.1 to Claude Fable 5.2, every request returns a 400 error.

The cause is the computer use declaration. Claude Fable 5.2 rejects a `tools` entry of type `computer_20251124` on every platform except Amazon Bedrock. Its replacement is the computer use toolset, `computer_toolset_20260801`. The migration has three parts:

1. Drop the beta header.
2. Declare the toolset in `tools` with no `name` and no display dimensions.
3. Update the agent loop for the toolset.

The new entry looks like this:

```json
{"type": "computer_toolset_20260801"}
```

Swapping the declaration is not the whole job, so the developer should schedule time for the agent loop changes too.